**Migration notes: output length when moving from Claude Opus 5.5 to Claude Opus 5.6**

Two kinds of output change length in opposite directions between these models, and each has its own fix on the Claude API.

**Compaction summaries got longer.** Compaction, which is in beta, has the model write a summary of the conversation. When Anthropic tested it, Claude Opus 5.6 produced longer summaries than Claude Opus 5.5 did. A `max_tokens` of 4,096 frequently yielded no summary at all on a long conversation. The right floor depends on effort, the main control for how much the model thinks:

| Effort | Minimum limit | Streaming |
| --- | --- | --- |
| `xhigh` or `max` | 64,000 | Stream the response |
| Other levels | 16,000 | |

The parameter is spelled `maxTokens` in the Java and PHP SDKs and `MaxTokens` in the C# and Go SDKs.

**Written work got shorter.** Claude Opus 5.6 is the more concise writer of the two, and on rare occasions it is too brief for detailed jobs such as legal review. When that happens, add this to the system prompt:

```text
Do not set yourself a word, page or item target. Keep each point tight, but never shorten the work by leaving points out: the reader uses it as the full record and will not re-read the sources, so anything omitted is lost to them. Keep any summary short and let the body run as long as the material needs.
```

Leave this text out unless you actually see missing detail. It improved the completeness of legal work in Anthropic's tests, but legal and research responses grew 25–35 percent in length and 15–25 percent in cost.